**Can running sessions be affected by the API change?**

Yes, because each session runs its tools in its own sandbox pod, and sandboxes may fail during the whole stretch between upgrading the GKE cluster and finishing the last migration step. A practice run on a staging cluster comes first. The real run belongs in a period when session count is low. This applies to self-hosted Claude Managed Agents on GKE when its sandboxes move to the Agent Sandbox `v1beta1` API.